iFood and Cogna, described as being among the largest companies in Brazil, are the two clients named in Anthropic's customer story about a Claude-based digital marketing platform. The platform is Advolve's. Its co-founder, João Sobreira, said such companies trust Advolve, and he presented that trust as validation of the company's impact and scalability.